Lyrenth, a web-reading plugin in the Claude marketplace, provides three tools: `read_url`, `read_urls` and `check_usage`. The first reads one page, the second batches several URLs into a single call, and the third reports on the user's plan and credits. Pages come back as AIDocuments, Lyrenth's name for clean Markdown plus title, description and structure.